**The web-fetch-only `*` entry in `allowedEgressHosts`**

This `allowedEgressHosts` entry in Claude Desktop on 3P (third-party deployments) lets web fetch in tasks and chats open any public web page:

```json
{"host": "*", "tools": ["WebFetch"]}
```

With no plain entry beside it, the rest is treated as unset unless `none.invalid` is added. Older apps and terminal Claude Code see the list as empty or unset. Web fetch refuses private addresses, but behind a proxy the proxy can decide. In Code, web fetch is not limited to this list.